The web-artifacts-builder skill in Anthropic's anthropics/skills repository includes design and style guidelines for the claude.ai artifacts that Claude builds with it. The guidance is labeled "VERY IMPORTANT" and names four things to avoid: excessive centered layouts, purple gradients, uniform rounded corners and the Inter font. The stated reason is to steer clear of what is often referred to as "AI slop".